A portfolio manager who is new to the tooling only cares about the finished document, so she considers asking Claude for the last step without doing any earlier work. What would she see?

The initiating-coverage skill in Anthropic's financial-services repository includes an example dialogue for this case. The user types:

```
Use initiating-coverage, Task 5 for Tesla
```

Task 5 is report assembly, the last of five tasks. In the example, Claude checks Task 1 (company research), Task 2 (financial model), Task 3 (valuation) and Task 4 (charts), and marks each one "NOT FOUND". It then declares "VERIFICATION FAILED" and explains that Task 5 requires all previous tasks to be complete. It lists Tasks 1 through 4 in order, followed by a return to Task 5, and closes with a question: "Would you like to start with Task 1 first?"